**Any terminal commands to verify my Zoom Video SDK token endpoint and app page are up?**

Yes. The Video SDK runbook in the partner-built Zoom plugin, part of Anthropic's `knowledge-work-plugins` repository, offers two copy/paste validation commands:

```bash
# 1) Verify signature/token endpoint responds
curl -sS -i "$VIDEO_SDK_BASE_URL/api/signature"

# 2) Verify app page is reachable
curl -sS -i "$VIDEO_SDK_BASE_URL"
```

Both commands build their address from the `VIDEO_SDK_BASE_URL` variable. The first checks that the signature/token endpoint responds, and the expected result is JSON. The second checks that the app page is reachable, and the expected result from the app route is HTML.